`items.sources.instructions`, in the Anthropic Terraform provider's `anthropic_beta_claude_tag_slack_workspaces` data source, is a read-only list of every settings level that contributes text to a workspace's `instructions` setting. Levels appear broadest first, in the order their text is joined, and the list is empty when none contributes. Its elements have the same six read-only nested attributes as `items.sources.guest_policy`, the attribute that names the origin of the guest policy:

```
default
slack_channel
slack_default
slack_grid_channel
slack_parent_channel
slack_workspace
```